Appointing a co-host in a Zoom Video SDK for Web session is done with `client.makeManager(userId)`, and handing over the host role with `client.makeHost(userId)`. Only the host can eject a participant, using `client.removeUser(userId)`. Silencing people is a job for the stream from `client.getMediaStream()`: the Zoom plugin for Claude lists `stream.muteAllAudio()` for all participants and `stream.muteAudio(userId)` or `stream.unmuteAudio(userId)` for one.

```javascript
await client.makeManager(userId);
await client.makeHost(userId);
await client.removeUser(userId); // host only

const stream = client.getMediaStream();
await stream.muteAudio(userId);
await stream.unmuteAudio(userId);
await stream.muteAllAudio();
```